**Q: My understanding is that Claude only gets the access I grant when I connect Chariot, and not the run of our whole account. Do I have that right?**

That matches what Chariot's listing in the Claude marketplace says. The listing describes the Chariot plugin, which handles nonprofit donations and deposits, as using "secure OAuth access scoped to exactly the data and actions you authorize." The scope has two parts. One is data, meaning what can be reached, and the other is actions, meaning what can be done. By the listing's account, the user's authorization sets both.